`Approve` and `RunCustomTool` are typical names for two functions that a developer writes for a Claude Managed Agents client (beta) in C#: one decides whether a paused tool call may proceed, and the other executes a custom tool. Called inline from the loop that reads the session's event stream, they hold that loop up, so it answers one call at a time. When a tool is slow or an approval waits on a person, move that work into its own task and the loop keeps reading events.